**We rotate testers on our Sign in with Claude app to stay under the limit. What happens to the tokens of the person I swap out?**

They might keep working. When you remove an address from **Test users**, the list of up to 10 people who can sign in while an app is in testing, the tokens that your app already holds for that person might remain usable until they expire.

So don't treat the removal as a guaranteed immediate cutoff, and don't write tests that expect an old token to fail right away. While the app is in testing, a person who's no longer listed sees a message that the app is in testing on a new sign-in attempt. Sign in with Claude is a beta feature.